Behind a bicycle-repair advice app is a router that sends some questions to Claude Fable 5.1 and others to Claude Sonnet 5.6. The request bodies are identical apart from the model name, and the developer assumes both models are asked to work equally hard.

They are not, because the requests omit the `effort` parameter, which steers how much a model thinks under adaptive thinking. Its default on the Claude API varies by model. Claude Fable 5.1 and Claude Fable 5.2 default to `high`. Claude Opus 5.6, Claude Sonnet 5.6 and Claude Haiku 5.5 default to `medium`.

The app's Fable traffic therefore runs at `high` and its Sonnet traffic at `medium`. Setting `effort` explicitly to one value puts both routes on the same level. One caution applies before adding more models to the router: a Claude model with no listed default effort does not support the parameter.